Memory stores keep working when Claude Managed Agents (beta) sessions move into per-session pods on your Kubernetes cluster with Anthropic's `cma-sandboxes` Helm chart, as long as the default sync settings suit you. Custom tools are the feature to check for, because these pods lack support for them. The process that runs inside every one of these sandbox pods is the worker from the `ant` CLI.